**`inference_data_privacy.human_review`**

`human_review` is the Workspace's human review setting, as read by the `anthropic_beta_workspace` data source of the Anthropic Terraform provider. Its read-only `type` string is "disabled" or "enabled". A value of `disabled` is not enough alone: Anthropic's human review is off only while the setting is `disabled` and Anthropic's approval stands. Reading it requires `efs-2026-10-01` in `betas`.

```hcl
data "anthropic_beta_workspace" "example" {
  workspace_id = var.workspace_id
  betas        = ["efs-2026-10-01"]
}

output "review" {
  value = data.anthropic_beta_workspace.example.inference_data_privacy.human_review.type
}
```